**Annotated output from a scheduled EFS status run**

The lines below come from an imaginary scheduled job at a platform that offers Enterprise Frontier Safeguards (EFS) to other companies. The job retrieves each customer's user profile and reads `programs.efs` (C#, Go: `Programs.Efs`). It runs even though the platform subscribes to status change events, because those events don't report every change. Anthropic can withdraw a customer's approval and then refuse their requests in a workspace with EFS on, and a regular check finds that out before failed requests do.

*Alder Freight: status `rejected`.* The platform moves Alder's traffic off EFS.

*Birch Labs: a feature the platform relies on is `inactive`, and the eligibility mark is still in place.* Nobody at the platform removed the mark, so the next step is to ask the Anthropic account team.

*Cedar Media: `programs.efs` is `null`, and the mark was removed last week.* An empty value after removing the mark is expected and needs no action. Python and Rust show it as `None`, Ruby as `nil`, and Java as `Optional.empty()`.

*Dogwood Retail: `programs.efs` is `null`, and the mark was never removed.* The value matches Cedar's, but here it is a problem, handled by the "A customer has no status" procedure.

*Elm Tours: gets zero data retention (ZDR) instead of EFS.* The `rejected` and `inactive` responses used for Alder and Birch are replaced for this customer by the rules for stopping ZDR.

*Eligibility list: new version found.* The platform uses that version for customers it hasn't marked yet. Anyone who was eligible when first served with EFS stays eligible even after coming off the list, unless Anthropic says otherwise.